`time.monotonic()`, `output_config` and `response.usage` are the working parts of Anthropic's Python program for comparing effort levels in the Claude Messages API. Effort, the setting for Claude's token spend, is the only thing that changes between calls. Each pass prints output tokens, thinking tokens and seconds. Any level that the model lacks should be removed from the tuple.

```python
import time
import anthropic

client = anthropic.Anthropic()

prompt = (
    "A team of 6 engineers runs a monolith with 40 deploys a "
    "week. Should they split it into microservices? Give a "
    "recommendation in under 200 words."
)

for effort in ("low", "medium", "high", "xhigh", "max"):
    started = time.monotonic()
    response = client.messages.create(
        model="claude-opus-5-6",
        max_tokens=16000,
        output_config={"effort": effort},
        messages=[{"role": "user", "content": prompt}],
    )
    seconds = time.monotonic() - started
    details = response.usage.output_tokens_details
    thinking = details.thinking_tokens if details else 0
    output = response.usage.output_tokens
    print(f"{effort}: {output} output, {thinking} thinking, {seconds:.1f}s")
```